**Per-conversation token reports that come out too low**

A dashboard shows each customer's token consumption, and its figures fall short for long conversations that were summarized. The likely cause is that it reads only the top-level `input_tokens` and `output_tokens`. With Claude's on-demand compaction (beta), those two fields are zero on the response to the summary request, since no reply was generated. The tokens that the summarization call used are recorded elsewhere in the response: in the `compaction` entry of `usage.iterations`. Summing across `usage.iterations` gives the conversation's real total.